Before writing a parser for a museum audio-guide kiosk, a developer wants to know which signal means "a new caption is coming" and which one carries the words. The kiosk displays replies from Claude Managed Agents as they are generated.

With live previews enabled through `event_deltas[]`, the stream marks the beginning of a previewed event with `event_start`, which names the upcoming event's `type` and `id`. For `agent.message`, `event_delta` events with incremental text come next:

```json
{"type": "event_start", "event": {"type": "agent.message", "id": "sevt_01abc..."}}
{"type": "event_delta", "event_id": "sevt_01abc...", "delta": {"type": "content_delta", "index": 0, "content": {"type": "text", "text": "Here is the summary"}}}
```

The kiosk opens a blank caption on the first line and appends `delta.content.text` from each line of the second kind. When the buffered `agent.message` with that `id` arrives, its content replaces the preview.